An electrician is bidding a job with one task he has never billed before. His past quotes have nothing similar, and his rate card doesn't list it. He would like Claude to fill in something plausible.

In Anthropic's Small Business plugin, the proposal-builder skill's gotchas file tells Claude never to invent a rate. Labor rate is the owner's core economics, and a plausible number that slips past him either loses the job or loses money on it. With no comparable in the owner's history and nothing in the rate card, Claude should leave the price blank and ask, as in the file's example:

```
Line 4 — Controls integration: $______

No comparable in your history, nothing in the rate card. Everything else is
priced. Give me a number and it's ready.
```

The file reasons that a blank is honest and takes five seconds to fill, while a fabricated figure takes ten minutes to notice and might not be noticed.